A solo iPhone developer has a travel app with video support through the Zoom Contact Center SDK. He wants a checklist for his integration, including what to do when a video session has to reconnect.

The Zoom plugin for Claude, a partner-built plugin in anthropics/knowledge-work-plugins, has one in its contact-center samples validation. It gives this confirmed iOS native lifecycle:

- Set `ZoomCCInterface.sharedInstance().context`.
- Initialize the service with an item.
- Use `fetchUI` to present.
- Forward app lifecycle callbacks to the SDK.
- Use the rejoin handler path for video reconnect.

The last step answers his question: video reconnection goes through the rejoin handler path. He should also confirm that his app passes its lifecycle callbacks on to the SDK, which is a separate step in the pattern. The iOS package among the plugin's validation references is `ios-zccsdk-5.2.0.zip`.